Seeing `<redacted>` on both sides of a Cowork OpenTelemetry resource attributes change does not show that the attributes stayed the same, because in the Claude Compliance API that marker says only that they were set and their value is not recorded. Cleared attributes appear as an empty string. On the before side, `<unavailable>` signals that no record exists of whether they were set. The fields concerned are `previous_otlp_resource_attributes` and `new_otlp_resource_attributes` of the `org_cowork_otlp_settings_updated` activity.